**TTL on an `events/subscribe` refresh**

An `events/subscribe` refresh grants the webhook TTL again in the MCP Events Extension proposal (SEP-3415, 2026-10-05), under the same rules as the initial subscribe. The refresh carries a `ttlMs` suggestion that may differ from the earlier one, and the server returns a fresh `refreshBefore`. A client can thereby lengthen or shorten its refresh cadence. It can also turn a no-expiry subscription back into a finite one by suggesting a finite value:

```jsonc
"ttlMs": 3600000
```